**Q: I'm new to contracts. An NDA says a breach may cause "irreparable harm" and allows injunctive relief. I assume Anthropic's triage-nda skill treats that as a warning sign?**

It doesn't. The `triage-nda` skill in Anthropic's legal plugin (knowledge-work-plugins repository) treats as standard an acknowledgment that breach may cause irreparable harm and that equitable relief may be appropriate. It lists this check under injunctive relief. The skill's concerns about remedies lie elsewhere. It says that liquidated damages clauses, meaning pre-determined damages, should be avoided in NDAs. It also tells Claude to check that remedies are not one-sided: in a mutual NDA, the remedies provisions should apply equally to both parties.